# Runbook review: four corrections for a Claude Enterprise MCP tunnel

A team runs two MCP tunnel installs in Claude Enterprise. Install A uses a setup token. Install B uses the "your own server certificate" option. These review comments address lines in the team's draft runbook. CA means certificate authority, and the setup component is the part of the tunnel stack that can take on certificate work.

> "Install A: ask an Owner to add the CA in claude.ai."

Remove this step. Under a setup token, the setup component both creates and adds the CA. It also issues and renews the proxy's server certificate, and the CA key is in the deployment. The Owner step belongs to Install B.

> "Install B: the stack renews the server certificate."

This is wrong for B. Here the team creates the CA, an Owner or Primary Owner adds it, and the CA key remains in the team's own certificate system. The team issues the server certificate, so the team has to check it and renew it. Please name who does that.

> "Install A: no certificate dates to watch."

Renewal of the server certificate is covered, but CA expiry is not. Whichever of the three options an install uses (setup token, your own CA, or your own server certificate), you replace the CA in time, ahead of its expiry. Add a CA replacement entry for both A and B.

> "To move A to our own CA, switch the option on the running install."

Rewrite this as a replacement. The certificate option of a running install changes when a second install replaces the first, so the runbook should describe that second install.